A freelance developer builds a product-description generator for small shops using the Claude API. His prompt is one long paragraph where instructions, shop data and style wishes run together, and he keeps adding sentences in the hope of better results. Claude Academy has a module on writing prompts: "Prompt engineering techniques", part of the course "Building with the Claude API". After an introductory lesson called Prompt engineering, it has four technique lessons: Being clear and direct, Being specific, Structure with XML tags, and Providing examples. For his tangled paragraph, the lesson on structuring with XML tags is the obvious match, while Providing examples relates to showing the style he wants. The module comes directly after Prompt evaluation in the course and ends with the Quiz on prompt engineering techniques.